`settings/brand-voice.local.md.example` is the per-project settings template that ships with Brand Voice, a plugin that Tribe AI built for Claude Cowork. The plugin lives in the `partner-built/brand-voice` folder of the anthropics/knowledge-work-plugins repository on GitHub. The template is meant to be copied. The copy goes into your own project at this path:

```
.claude/brand-voice.local.md
```

After copying it, you fill in three things: your company name, the platforms you have enabled, and the known locations of your brand materials.